A weather-widget team chats with Claude in Slack. After one teammate's thread reply is blocked, the developer restarts the session, watches it get blocked again and concludes that restarting is broken.

Claude Tag is governed by Inference hooks, the Claude Enterprise feature through which an organization's AI security server allows or denies requests before inference. A restart creates a new session, and that session rereads the messages still in Slack. The denied text was still there, so it came straight back.

The cleanup comes first: the user edits the denied message, or deletes it if it is a reply, as this one is. Only then is the command sent, on its own:

```
@Claude !restart
```

It goes where Claude was answering, which means inside that thread for this team, or at the channel's top level when Claude was answering there.